After a heavy day of chatting with Claude about lesson plans, a middle-school teacher glances at his iPad. The tile that normally asks Claude for a classroom warm-up question now reads "Usage limit reached."

That tile is a custom widget made with Claude for iOS, a beta feature on the Pro, Max, and Ultra plans. Each answer a widget gets from Claude counts toward the plan's usage limits. A widget that asks Claude shows "Usage limit reached" when the account is past the plan's limit and has no usage credits to draw on. With usage credits on, answers past the limit would use those credits, even while the app is closed.

The wording helps him tell two limits apart. "Daily limit reached" can appear after a widget has asked Claude 30 times in a day on one device.